# Troubleshooting: a request fails with Claude Opus 5.6 as the advisor

**Symptom.** A Messages API request uses the advisor tool (beta), through which a faster executor model consults a higher-intelligence advisor model during generation. The executor and advisor form a valid pair, yet the request fails once Claude Opus 5.6 (`claude-opus-5-6`) is named as the advisor.

**What to check.** Look at the data retention setup of the organization or workspace that sends the request. Claude Opus 5.6 belongs to a group called Covered Models. These models require 30-day data retention, unless the organization qualifies to use them with zero data retention. The rule follows the model into the advisor role, so checking only the executor is not enough. If the organization or workspace doesn't meet the requirement for the Covered Model that is advising, the request fails.

**Why this can be surprising.** The advisor tool itself is eligible for zero data retention. That eligibility comes with restrictions for Covered Models, and it does not remove the retention requirement of a Covered Model chosen as the advisor.

**Resolution.** There are two paths:

1. Keep Claude Opus 5.6 and meet its requirement, either through 30-day retention or by being an organization that qualifies for zero data retention on Covered Models.
2. If the requirement can't be met, change the advisor to Claude Opus 5.5 (`claude-opus-5-5`). It isn't a Covered Model.

The second path leaves the executor choice untouched, because Claude Opus 5.5 can advise the same executors as Claude Opus 5.6. Only the `model` value inside the advisor tool definition changes.